The Zoom RTMS heartbeat keeps both WebSockets alive: the signaling (control) connection and the media (data) connection. On each, the server sends a Keep Alive Request (msg_type 12) and the client answers with a Keep Alive Response (msg_type 13). The Zoom plugin's RTMS reference in anthropics/knowledge-work-plugins shows the reply, to be sent immediately, where `ws` is the socket and `receivedMessage` is the request:

```javascript
ws.send(JSON.stringify({
  msg_type: 13,
  timestamp: receivedMessage.timestamp
}));
```